**Exit code `15` of the MCP Inspector CLI**

Exit code `15` (`server_card_check_failed`) means that the `server-card/check` method found a failing hosting check. The method examines how a Server Card, the JSON document describing a remote MCP server, is hosted. Failures include an unreachable card, a schema error and missing CORS headers. The MCP Inspector CLI prints the report first, and warnings don't fail the run. A `400`, `404`, `405`, `406` or `410` means no card is offered, which skips the remaining checks and exits `0`.

```bash
mcp-inspector --cli --method server-card/check https://example.com/mcp/server-card
```